**A 400 error from a Managed Agents memory store request**

A 400 response comes back when a Claude Managed Agents memory store request is sent with two beta headers, the general Managed Agents one and the memory one. This can happen in hand-written HTTP code that attaches `managed-agents-2026-04-01` to every request and then adds the memory value on top. Memory store calls take only the memory value. Calls made through `client.beta.memory_stores.*` have it filled in by the SDK, and its name is `agent-memory-2026-07-22`.

```
# agents, environments, sessions, vaults, deployments, deployment runs
anthropic-beta: managed-agents-2026-04-01

# memory stores
anthropic-beta: agent-memory-2026-07-22
```